Once a key has been created in the Claude Console (https://platform.claude.com/keys/api-keys), there are two ways to hand it to `ant`, the Claude Platform command-line tool, as an alternative to interactive sign-in. For regular use, the key goes into the environment as `ANTHROPIC_API_KEY`. For a substitute that should apply to one invocation only, the key is piped into the command, which must include the `--api-key-stdin` flag.